**Why a person's plugin does not see an organization plugin's environment calls**

When a plugin belonging to an organization reads an environment variable, writes one or logs a line in Claude Code, the event skips the hooks of plugins a person has installed, known as the user tier. A read through `$.env.get` returns the environment as written, without those hooks taking part. This routing is the work of the built-in `sec-default` mod, which covers these three cases in its `env.get`, `env.set` and `ui.log` rows.